A designer who codes her own portfolio site added an embedded Zoom call for client reviews. The call connects, but Zoom's interface looks broken. Her stylesheet opens with a rule that zeroes the margin and padding of every element on the page.

The `build-zoom-meeting-sdk-app` skill in the Zoom plugin in Anthropic's anthropics/knowledge-work-plugins repository warns about this pattern for the Zoom Meeting SDK on the web: a global reset such as `* { margin: 0; }` breaks Zoom's UI. The universal selector matches Zoom's elements along with her own. The skill's advice is to scope styles to the app's own container:

```css
/* BAD */
* { margin: 0; padding: 0; }

/* GOOD */
.your-app, .your-app * { box-sizing: border-box; }
```

With her content wrapped in `.your-app`, the scoped rule reaches only that element and its descendants.